# Maintainer's Note: Tracking the MCP Specification After 2026-07-28

**Purpose.** This note records which changes in revision 2026-07-28 of the Model Context Protocol (MCP) specification affect how a library maintainer follows the protocol over time.

**Reading feature status.** With SEP-2596, the specification adopted a feature lifecycle and deprecation policy. The policy named three states for features (Active, Deprecated, and Removed), required a deprecation window of at least twelve months, and established a registry of deprecated features. Our compatibility table will use the same three state names.

**Features affected now.** Roots, Sampling, and Logging were deprecated together by SEP-2577. Existing support in the library can stay for the moment, because the three features continue to function fully throughout the deprecation window. For the new client we are about to write, we will follow the guidance that new implementations should not add support for them.

**Following proposals.** SEPs are the numbered proposals behind specification changes, and SEP-1850 formalized a workflow for them built on pull requests. Each one is a markdown file in the `seps/` directory, its number comes from its pull request, and its status is managed with labels on that pull request. The workflow also covered the responsibilities of sponsors. To check where a proposal stands, we read its labels.

**Refreshing the schema copy.** The library's copy of `schema.json` should be replaced. Earlier output restricted minimum, maximum, and default to integers because the generator ran with `--defaultNumberType integer`. Revision 2026-07-28 fixed the file so that those fields are `number`, in agreement with the TypeScript definition.